**A developer is leaving the team and ran `claude auth logout`. That kills their Entra ID refresh token too, doesn't it?**

No. The command removes Claude Code's in-app sign-in from the computer, whether it's in-app Google, Workforce Identity, or Entra ID sign-in, but it revokes nothing at Microsoft or at your identity provider. The only in-app sign-in that `claude auth logout` also revokes is Google sign-in, which it revokes at Google.

To stop a stored refresh token from working, revoke the developer's sessions in Microsoft Entra ID. For in-app Workforce Identity sign-in, revoke their sessions at your identity provider instead. These in-app sign-ins belong to a connection that your organization sets in the Enterprise Admin Console.